`unreadable` differs from `not_checked` in the Compliance API's `purview_sensitivity_labels` field (beta, Claude Enterprise). As a `type`, `unreadable` says that Anthropic couldn't read a Microsoft Purview sensitivity label, for example from a damaged, password-protected, or older-format Office file. `not_checked` says that Anthropic didn't read the labels, as with files over 30 MiB, or that the read didn't finish. A third value, `not_applicable`, marks a kind of file that Anthropic doesn't read labels from, such as an image.